**Failed tool result requests: send again**

A tool result is the client's report of a tool call's output, such as `user.custom_tool_result`. When the request carrying it fails with a network error, a 429 or a 5xx status, the client resends it. This applies to Claude Managed Agents (beta) sessions with async tools, in which the agent works on while calls are open. Giving up would leave the call waiting, because it waits until it has a result. Resending is safe, because a second result has no effect on the call.